**Why Claude sees a summary and not the raw rows**

Say a tool returns thousands of log rows, yet Claude receives only the short count that a script printed at the end. The rows were delivered to the script itself: the code execution container paused at the tool invocation, the call ran, and the code picked up the result and worked through it using ordinary control flow. Nothing but the script's final output reached Claude's context. A Claude API request behaves this way under programmatic tool calling.